**We switched from Claude Haiku 4.5 to Claude Opus 5.6 and our large photos now use far more tokens. Should we be shrinking them ourselves?**

Probably. Claude Opus 5.6 is on the high-resolution tier (Claude 4.7 and later models), and Claude Haiku 4.5 is on the standard tier. The same image can use up to roughly three times more visual tokens, which are 28×28-pixel patches, on the high-resolution tier. A 3840x2160 px photo costs 4,784 tokens there against 1,560 on the standard tier.

The extra fidelity serves computer use, screenshot understanding and dense documents. If you don't need it, downsample before sending to control token costs. Resizing before upload also minimizes latency and simplifies coordinate-based workflows, such as those using bounding boxes.